**`web_fetch` and organization domain lists**

`web_fetch` in Claude Managed Agents (beta header `managed-agents-2026-04-01`) is subject to two layers of domain rules when an organization sets allowed or blocked domains for web fetch on the Claude Console's Capabilities page. A URL must pass the organization's list and also the agent's per-tool lists. The same requirement holds for any URL that a redirect leads to. If any list excludes the URL, the call returns an error result to the agent.